**Q: We run Claude on both Amazon Bedrock and Claude Platform on AWS. What do I need for linking AWS to our CVP application, and does it matter which one goes first?**

Order matters: link Claude Platform on AWS before Amazon Bedrock.

To link AWS for Anthropic's Cyber Verification Program (CVP), open Linked accounts in the Verification Portal, select "Link account," and choose AWS as the provider. Enter your 12-digit account ID, then create the verification role using either the portal's launch link or its command. After that, select "I've granted access" and then "Verify."

Keep in mind that applying through Amazon Bedrock is possible only if you have a data retention exemption that covers CVP.